**The Threads setting in Project settings > General**

The **Threads** setting, located in **Project settings > General**, holds the model and effort used for new threads in a Claude Code project. Threads are the parallel sessions that Claude starts to carry out tasks. Checking this setting is one of the recommended steps before you send a new project its first batch of work. Projects are in public beta on Pro, Max, Ultra, Team, and Enterprise plans.